**Ending raw video capture in a Zoom meeting on Windows**

Shutting down raw video capture takes two steps in order: leave the participant's video stream, then halt raw recording. Before each step, the code confirms that the object it is about to use is not null. In the Zoom Windows Meeting SDK, as shown by the partner-built Zoom plugin's capture guide, the first step is `unSubscribe` on the video helper with `RAW_DATA_TYPE_VIDEO`, and the second is `StopRawRecording` on the recording controller.

```cpp
if (videoHelper) {
    videoHelper->unSubscribe(userId, RAW_DATA_TYPE_VIDEO);
}
if (recordingCtrl) {
    recordingCtrl->StopRawRecording();
}
```